**Hey all, I spent ages at the start of a Claude Code session talking through how a multi-package refactor should go, and much later it seemed like some of that discussion was gone. Is there a way to make the plan stick?**

That may be compaction. A long cross-package session in Claude Code compacts its context as the work continues, and conversation history is not guaranteed to survive that. A plan that exists only in the chat can therefore be lost. The fix is to do the planning in plan mode before editing, since Claude writes the plan to a file there. Each time the context is compacted, Claude Code re-injects that plan file, so the plan remains available to Claude even where the earlier conversation may not be.